**Q: My understanding is that if our commercial lending team uses Claude for Financial Services for underwriting, the banker still makes the final credit call. Have I got that right?**

Yes. Anthropic describes the commercial banker as owning the credit decision. What Claude for Financial Services takes on is the preparation in Excel: it drafts credit memos, underwriting models, financial spreads, and covenant analysis. In that work Claude pulls spreads, runs ratios, and structures the writeup of the memo. Once those materials are drafted, whether to extend the credit remains the banker's decision, consistent with Anthropic's general description that Claude does the assembly and the professional keeps the judgment calls.